Server-Sent Events (SSE) allow responses to be streamed in real time from a server to a client. In a Claude support chatbot, SSE is one characteristic that the HTTP service wrapping the chatbot code could have, alongside caching and context retention. It provides a smooth, interactive experience when working with large language models (LLMs).